A user profile in the Claude API is a record of an entity that a platform serves through the API. The entity can be an end-user of the platform's product or a company to which the platform resells Claude access. Each profile has an `id`. When a Messages, Message Batches or token counting request carries that `id` in the `anthropic-user-profile-id` header, the request is attributed to the entity.

```http
anthropic-user-profile-id: uprof_...
```